# Checklist before changing the `Model` string in a Go service

Swapping a model id in Anthropic Go SDK code takes one line, but the thinking configuration (how Claude's internal reasoning is set up) may be invalid on the new model. Run these checks first.

- [ ] **Search for `ThinkingConfigParamOfEnabled`.** This helper sets a fixed token budget for reasoning. Fable / Mythos 5/5.1/5.2, Opus 4.7+ and Sonnet 5+ have removed it, and a request that sends it gets a 400 error. Opus 4.6 and Sonnet 4.6 treat it as deprecated.

- [ ] **Replace any match with adaptive thinking.** For all the models just listed, adaptive is the recommended mode: Claude itself settles when to think and how much.

```go
adaptive := anthropic.ThinkingConfigAdaptiveParam{Display: anthropic.ThinkingConfigAdaptiveDisplaySummarized}
// in anthropic.MessageNewParams:
Thinking: anthropic.ThinkingConfigParamUnion{OfAdaptive: &adaptive},
```

- [ ] **Search for `OfDisabled`.** It appears as `anthropic.ThinkingConfigParamUnion{OfDisabled: &anthropic.ThinkingConfigDisabledParam{}}` and turns thinking off. If the target is Claude Opus 5.6, Claude Sonnet 5.6 or Claude Opus 5.5, delete it, because no effort level makes it valid and the result is a 400.

- [ ] **For Claude Opus 5, compare `OfDisabled` with the effort level.** The pair works at `high` or lower. At `xhigh` or `max` it fails with a 400.

- [ ] **Move depth control to effort.** Adaptive thinking combines with the `effort` parameter to weigh cost against quality. On Opus 5.6, Sonnet 5.6 and Opus 5.5, where thinking cannot be switched off, `Effort` under `OutputConfig` governs how deeply Claude reasons, so code paths that used to disable thinking should set a lower `Effort`.